A golf tee-time app looks up the weather for players, most of whom never mention Celsius or Fahrenheit. Its developer holds back from enforcing the argument format, worried that enforcement would make every field mandatory.

Strict tool use in the Claude API (`"strict": true` on a tool definition) doesn't demand that. A property can be defined and still be left out of `required`. A strict `get_weather` tool can define both `location` and `unit` while setting `"required": ["location"]`. Asked about San Francisco, claude-opus-5-6 can return this validated call:

```json
{
  "type": "tool_use",
  "name": "get_weather",
  "input": {
    "location": "San Francisco, CA"
  }
}
```

No `unit` field appears, and the input still matches the schema. In the Python SDK the app reads it from `response.content[x].input`, once the stop reason is `tool_use`, and must be ready for `unit` to be absent.